**What does `billing_error` want from me? Is my request body wrong?**

The error is about your account, not the request's format. The Claude API pairs `billing_error` with HTTP 402, and it signals an issue with your billing or payment information.

Where you look depends on how you access Claude. Review your payment details in the Claude Console at https://platform.claude.com, unless you use Claude Platform on AWS. In that case, check them in AWS Marketplace.

Don't confuse this status with spending limits. Reaching an organization or workspace spend limit that you set returns a 400 (Claude Code workspace limits can return a 429), and hitting your usage tier's monthly spend cap returns a 429.